# Worked Example: `user.login` Versus `user.email` in Okta for Claude

An admin of a Claude Enterprise organization provisions seats from Okta through SCIM and uses SAML single sign-on (SSO). Most people authenticate successfully but never reach their seats. The same steps apply to a Console organization using SCIM.

**Reading the two mappings.** The admin opens Applications → [Claude App] → Provisioning → To App → Attribute Mappings. The Value column of the `userName` row shows `user.login`, Okta's default SCIM mapping. Under Sign On → SAML Settings → Edit → Attribute Statements, the email attribute shows `user.email`. Two different fields confirm the mismatch.

**Why it breaks.** Okta configures provisioning and sign-in independently, in separate tabs. Claude pairs an SSO login with a seat by email and accepts only an exact string match. Here `user.login` holds plain usernames such as `testuser1`, so what SCIM sent differs from what SAML asserts.

**Ruling out an override.** The admin also checks for app-level attribute mappings, because `appuser.email` can override the profile's `user.email`.

**The fix.** SAML already uses `user.email`, the recommended claim and Okta's canonical address. The admin switches the SCIM source to `user.email` so that both sides agree, verifies that everyone's email field is populated, and clicks "Save." With OIDC, the matching setting is the email claim under Sign On → OpenID Connect ID Token → Claims.

**The re-sync.** An incremental sync runs, and the emails stay the same, because it does not update existing records after a mapping change. The admin clicks "Force Sync" in Provisioning → To App; Provisioning → Push Users → Push Now would cover selected people instead. After checking Reports → System Log for errors and seeing the new emails in the provisioning logs, the admin asks people to retry.